Structured outputs, which make Claude's response follow a JSON schema sent with the request, have stable status on each of these platforms:

- Claude API
- Amazon Bedrock
- Amazon Bedrock (bedrock-runtime)
- Claude Platform on AWS
- Claude Models on Google Cloud (Anthropic managed)
- Claude Models on Google Cloud (Google managed)
- Microsoft Foundry